**Q: My agent on `claude-opus-5-5` continues every time a turn pauses, and one turn ran far longer than I planned. Where should the brake go?**

Put it in the code that decides whether to resume. With Resumable Messages (beta) on the Claude API, one turn can span several requests, and each request that the API serves is billed. If your code resumes every pause, pick a limit for the turn, add up the `usage` from each of the turn's requests, and stop resuming once the total reaches that limit.

The approach differs when the SDK resumes automatically and your code isn't making that decision. In that setup, set the SDK's limit on resuming requests. Either way the control has to be yours, since `max_tokens` limits only one request.